Nesting is the detail to get right when pointing Claude at an uploaded PDF or text file. The ID returned by the Files API upload (`uploaded.id` in TypeScript) belongs one level down, in `source`, while the title and the citations setting stay at the top level.

```typescript
{
  type: "document",
  source: { type: "file", file_id: uploaded.id },
  title: "Q4 Report",
  citations: { enabled: true },
}
```

This shape is the `document` content block, which goes in a message's `content` array in a Messages API request.